Rystad Energy - Ask Data, a Claude marketplace plugin, does more than return numbers from Rystad's data cubes, the proprietary datasets such as UCube and PowerCube. After a cube has been queried, the plugin lets Claude explain the results, compare them and chart them. All of this happens in the same conversation where the user asked the question in plain language.